Ibrahim, an accountant, has a Gmail cleanup prompt that works in Claude in Chrome, Anthropic's browser extension, but he keeps forgetting to run it. He has been setting phone reminders and ignoring them.

A scheduled task in Claude Desktop can run the cleanup for him. He opens Claude Desktop, creates a scheduled task, and gives it the same prompt he already uses. He adds one line asking Claude to use Claude in Chrome, and he sets the task to require his computer.

The schedule has a firm condition: the task works only while the computer is awake and both Claude Desktop and Chrome are open. If Ibrahim's laptop is asleep in his bag or Chrome is closed, the cleanup won't work, so he picks a time when he is normally at his desk.